# Code review: a PDF question-answering feature whose answers can't be traced

**Context.** This Python change sends a PDF to the Claude API and displays Claude's answer. The document block under review:

```python
{
    "type": "document",
    "source": {
        "type": "base64",
        "media_type": "application/pdf",
        "data": file_bytes,
    },
}
```

**Comment 1: readers can't tell where the answer came from.** The block delivers the PDF, but it doesn't ask for citations, the Claude API feature that links a response back to passages in the provided document. People using this screen may believe Claude is answering from its training data. They also have no means of verifying a statement, or of knowing that our document was involved at all. Since the goal of the ticket is answers that users can check, the request should enable citations.

**Comment 2: two fields are missing.** Add `citations` with the value `{"enabled": True}`; this is what tells Claude to track where each piece of information is found. Add `title` as well, so the document has a name that people can read. The `source` object can stay as it is.

**Suggested revision:**

```python
{
    "type": "document",
    "source": {
        "type": "base64",
        "media_type": "application/pdf",
        "data": file_bytes,
    },
    "title": "earth.pdf",
    "citations": { "enabled": True }
}
```

**Comment 3: placement.** Keep `title` and `citations` as siblings of `type` and `source`, as in the revision. With this block, the response carries a trail from Claude's claims back to `earth.pdf`.